**Q: The owner-liveness-sweep findings list one owner as `verify-successor` and another as `review`. What's the difference, and what should I do with each?**

Both are dispositions of the `owner_missing` finding in the `owner-liveness-sweep` action of anthropics/claude-plugins-community. That finding is reported when an owner login no longer resolves because it was deleted or renamed away.

`verify-successor` applies when the owner's repositories still resolve at a canonical successor location. This is typically a publisher rebrand or transfer, so the job is to verify the successor and then refresh or re-pin the listing.

`review` applies when no repository resolves either. In that case the marketplace entries themselves need review.

`owner_missing` has the severity "Reported", so neither disposition fails the run.